**Decision guide: are Get and List wildcards enough for this role?**

Claude Platform on AWS names its IAM actions so that `aws-external-anthropic:Get*` and `aws-external-anthropic:List*` form a read-only boundary. Whether those wildcards suffice depends on the routes a principal calls.

**Browsing models: yes.** `ListModels` covers `GET /v1/models` and `GetModel` covers `GET /v1/models/{id}`. CloudTrail classifies both as Data (data-plane) events.

**Seeing a telemetry destination's workspaces: yes, with the right resource.** `GET /v1/organizations/telemetry_destinations/{id}/workspaces` requires `ListAccountTelemetryDestinationWorkspaces`. It is account-scoped, so use `Resource: "*"`.

**Adding or removing one of those workspaces: no.** For `/v1/organizations/telemetry_destinations/{id}/workspaces/{workspace_id}`, grant `AddTelemetryDestinationWorkspace` for `POST` and `RemoveTelemetryDestinationWorkspace` for `DELETE`. They apply only on a destination whose **Workspaces** option is **Selected**.

**Listing compliance activities: yes.** `List*` matches `ListComplianceActivities`, the action behind `GET /v1/compliance/activities`.

**Reading compliance review data: no.** Although these are `GET` routes, their actions start with `Reveal`, which falls outside both wildcards:

| Route | Action |
| --- | --- |
| `GET /v1/compliance/review/cases` | `RevealAccountComplianceReviewCases` |
| `GET /v1/compliance/review/cases/{id}` | `RevealAccountComplianceReviewCases` |
| `GET /v1/compliance/review/notices` | `RevealAccountComplianceReviewNotices` |
| `GET /v1/compliance/review/items/{id}` | `RevealAccountComplianceReviewItem` |

**Responding to a review case: no.** `POST /v1/compliance/review/cases/{id}/respond` needs `RespondToAccountComplianceReviewCase`, a grant separate from the one that reveals the case. The activity, reveal and respond actions are all Management (control-plane) events in CloudTrail.